**What the Default environment contains**

**Default**, the cloud environment that Claude Code onboarding sets up, carries no configuration of its own. Its network access level is **Limited**, which lets cloud sessions reach package registries and other allowlisted domains. It defines no environment variables and no setup script, so a session running in **Default** starts with just the pre-installed tools.